**Q: Most of the Anthropic Python SDK is generated. What lives in the hand-written directory?**

In anthropics/anthropic-sdk-python, `src/anthropic/lib/` holds the hand-written code. The repository's CLAUDE.md sorts its contents into two groups. The helper packages are `streaming/`, `tools/`, `credentials/`, `environments/`, `middleware/`, `sessions/` and `_parse/`. The shared modules are `_files.py`, `_retry.py`, `_scoped_client.py` and `_stainless_helpers.py`. The generator, which produces most of the SDK from the OpenAPI spec, never touches `src/anthropic/lib/`. Custom code also exists elsewhere, since hand-written methods and blocks sit inside many generated files, including `_client.py` and `_base_client.py`.